Who picks the end of the cached prompt prefix, the system or the developer? In the Claude Messages API, either can. A developer who leaves the choice to the system puts one field at the top level of the request and gets automatic caching. One who needs to say exactly which content is cached marks individual content blocks, and each mark is an explicit cache breakpoint. Both modes of prompt caching are set with the same field, `cache_control`, and only its location differs.